An interactive fiction app lets writers go back and rewrite earlier turns of their conversation with Claude, then continue the story. Before switching models, the developer wants to know whether resending an altered history is safe.

The relevant Claude Platform topic is preserved thinking and its prefix checks. Certain edits to earlier conversation turns are checked, and the checks apply on certain models. What a failed check does depends on the model, and there are two outcomes that code may have to handle.

The developer should compare the app's edit operations against the list of checked edits, see whether the target model is covered, and learn what a failure does there. An app that offers several models should prepare for both outcomes. All of this is described at:

```
https://platform.claude.com/docs/en/build-with-claude/preserved-thinking/prefix-checks.md
```